**Q: I turned on session metric pass-through on a Claude Code self-hosted runner. How does the data reach the runner, and why do series vanish after a while?**

At `--capacity` above one, with `OTEL_METRICS_EXPORTER=prometheus` on the runner host and `CLAUDE_CODE_ENABLE_TELEMETRY=1` in the session's environment, the runner rewrites the exporter of each session's child process. The child then pushes over OTLP, the OpenTelemetry protocol, to a loopback-only receiver on the health port. Each series is tagged with `session_id` and `client_platform` labels.

Series disappearing is expected: the runner evicts a session's series when that session ends. None of this rewriting applies at the default `--capacity 1`. Self-hosted environments are in public beta on Team and Enterprise plans.